**The opening of a `/pre-meeting` review prep document**

Claude for Financial Advisors is an Anthropic plugin, published in the GitHub repository anthropics/claude-for-financial-advisors. Its `/pre-meeting` skill builds a client review prep document by filling in the template at `skills/pre-meeting/templates/pre-meeting-template.md`. The document is titled "[Client Household Name] — [Timeframe] Review Prep". Two unnumbered parts come first, an Executive Summary and a Data Note. The numbered sections follow, starting with Client Snapshot, Relationship Signals, Since We Last Met and Portfolio Review.

The Executive Summary runs two or three sentences and is meant to be read just before the advisor walks in. It says where the household stands, names the one or two things that will shape the conversation, and flags anything already awaiting a decision. An open client request counts, and so does a commitment the advisor made. Two limits apply: the summary makes no suitability call, and it may contain nothing that the sections below it fail to support.

Figures in the summary are measured against a *reference*, the yardstick that the Data Note names. A figure is described as within or outside that reference, never as good or bad. Where the household has no reference, the summary says "no stated reference on file".

The Data Note states the reference in one of four forms:

1. An IPS (investment policy statement) with its date.
2. An assigned model with its name and as-of date.
3. A stated tolerance captured by the meeting-intelligence tool.
4. "no stated reference on file".

Whichever form applies, every figure that carries a reference repeats it in exactly that form. The Executive Summary is bound by the rule like any other part of the document.